**Clearing every piece of local Claude Code data before reassigning a computer**

When a developer leaves a HIPAA-ready Claude Enterprise organization, the administrator may need their computer free of all Claude Code session data, for example before handing it to someone else. Taking away the seat or account won't achieve that, and neither will running `/logout`, since both leave local data in place. The `claude purge` command removes most of it but skips places such as `~/.claude/jobs/`, `~/.claude/paste-cache/`, and the Claude Desktop data folder. For complete removal, the administrator can wipe the machine using the organization's device management tool.